**Skill, CLAUDE.md, or prompt?**

When deciding where a piece of guidance for Claude Code should live, ask whether it is institutional knowledge that has to be applied consistently. An API design convention is one example. If the answer is yes, Claude Academy's AI-native SDLC playbook says to write it as a skill, a folder holding a `SKILL.md`. If the content really belongs in a prompt or in the repo's `CLAUDE.md` file, it should stay there and not be turned into a skill.